The task handed to a procurement coordinator at an engineering firm was simple to state: find out how to get the company in line for Anthropic's newly announced safeguards offering, and check whether it concerned their kind of account. The Claude changelog entry of September 1, 2026 on Enterprise Frontier Safeguards (EFS) answered both parts. It listed EFS under the Security department and gave the account types as Enterprise and API. It also gave the way to start, which is for eligible customers to request access with the form in Anthropic's announcement. The coordinator compared the firm's account type with that list and told her manager that the request goes through the form, and that Anthropic opened it to eligible customers.